**Sign in to Amplitude as Claude**, one of two authentication routes for Claude Tag's Amplitude connector, connects to the MCP server for Amplitude's US data center. It is the wrong choice for an organization whose data Amplitude hosts in the EU. An admin can tell by the sign-in address: if the organization signs in at `app.eu.amplitude.com`, its data is in Amplitude's EU data center, and the admin uses the API key route (**Paste an API key**) instead.